The Compliance API uses 409 Conflict when a request clashes with the current state of the resource it targets. This status is not one to retry immediately. The conflict has to be resolved first, for example by detaching child resources, and the retry comes after that. Waiting and backoff are the remedies for other statuses, such as 429 and the transient 502, 503, 504 and 529 errors.